A 200 response from `POST /v1/organizations/users/{user_id}/sign_out`, the beta Admin API member sign-out for Claude Enterprise, doesn't vouch for two of the request's steps. The first clears the record of browsers where the person chose to skip Claude's two-step verification, so the next sign-in on them asks for the second step again. The second removes push-notification registrations for the person's phones, desktop apps, and browsers. That removal runs asynchronously, usually finishing within a minute and in rare cases taking longer.